`content: null` on a `compaction` block in the Claude beta Messages API marks a failed compaction. A `compaction` block normally carries a summary of previous context in `content`, but when the value is null there is no summary, and the server treats the block as a no-op. Null and the empty string are not interchangeable here, because an empty string is not allowed as `content`.

```json
{
  "type": "compaction",
  "content": null
}
```